The README of `litigation-legal`, Anthropic's Litigation Counsel Plugin in the anthropics/claude-for-legal repository, states: "Every output is a draft for attorney review — cited, flagged, and gated — not a legal conclusion." It divides the labor between the plugin and the lawyer. The plugin reads the documents, applies the user's playbook, finds the issues and drafts the memo. A lawyer then reviews, verifies and decides.